**Q: Am I right that the Pitch Agent's pitch-deck skill calls for checking the growth projections on a market sizing slide by hand, not just trusting them?**

You are. The skill's Content Mapping Reference, in Anthropic's `anthropics/financial-services` repository, says projections should be verifiable using the CAGR (compound annual growth rate) formula, and one of its verification questions for market sizing / TAM (total addressable market) slides is "Do CAGR-based projections match when manually verified?" Three other questions accompany it. One asks whether all source figures match the original documents. Another asks whether the consensus is calculated correctly, not just copied from one source. The last asks whether projection years are consistent across all figures on the slide.